An IT administrator at a marketing firm has been asked what exactly gets added when a colleague installs a search-optimization plugin for Claude. She needs to name the parts before writing it into the team's tool inventory. The Seo Pop plugin in the Claude marketplace includes two components. The first is a connector named Seo Pop, which connects to seopop.io. The second is a skill named seo-pop, written in lowercase with a hyphen, which is used when someone asks about a website's SEO or AI search presence. So her inventory gets two entries under one plugin: the Seo Pop connector, tied to the seopop.io domain, and the seo-pop skill. Both appear under "What's included" on the plugin's page at claude.com/marketplace/plugins/seo-pop.